"Why is the login page slow today?" Hana, an engineering manager, has that question before a status meeting. She rarely writes monitoring queries herself, and a general explanation of what can cause slowness wouldn't help her. She needs to know about her company's systems as they are running now.

According to its Claude marketplace listing, the Dynatrace plugin for Claude Code lets users ask in plain language and get answers "grounded in what's actually happening in your environment, not just documentation summaries." The grounding comes from the connection: the plugin links Claude Code to the user's Dynatrace environment and pulls real data, such as logs, metrics and traces, into the session. Hana can type her question in ordinary words in Claude Code, and the listing says the answer draws on her company's Dynatrace environment.